**Claude Opus 5.5 and the `computer_20251124` tool type**

Claude Opus 5.5 (`claude-opus-5-5`) on the Claude API doesn't accept `computer_20251124`, one of the versions of the computer use tool. A request that lists it receives a 400 `invalid_request_error` starting with:

```text
'claude-opus-5-5' does not support tool types: computer_20251124.
```

Including the beta header for that tool version makes no difference to the outcome. The request has to send a computer use version that the model accepts.